A team that wants to test automated routing needs real past tickets to test on, so a sample set of historical support tickets is one requirement for starting. The team also has to be able to reach its current support ticketing system and know that system well. On the Claude side, two things are needed: an installed Anthropic SDK and a Claude API credential. These four items together make up the prerequisites for building customer support ticket routing with Claude.